A hobby trader spends his evenings building spreadsheet formulas for moving averages and momentum measures, and he often finds errors in them. He asks whether those chart measures can be computed for him while he works in Claude.

They can, through the Twelve Data connector for Claude, which calculates 100+ technical indicators. A technical indicator is a figure derived from market data such as price and volume. The Claude marketplace listing names RSI, MACD, Bollinger Bands, EMA, SMA, ATR, Stochastic, Ichimoku, SuperTrend and VWAP, and notes that there are more. The trader states in plain English which indicator he wants for which instrument, for example the RSI of a stock, and the connector picks the endpoint and builds the parameters. The connector's tool list includes one named `get_technical_indicator`. Since the connector handles the calculation, his own formulas are no longer needed for the indicators it covers.